New constraints, a changed persona, or a detail looked up at runtime may need to shape an agent's behavior for the remainder of a Claude Managed Agents session. A timezone such as America/New_York is a typical case, since it stays relevant on later turns too. Content added as system-level context takes effect on the accompanying turn and carries through all subsequent ones. Provided the agent's primary model supports it, the event for this is `system.message`.